Before freeing workers on the Docker Compose stack of self-hosted Claude Managed Agents, you need to know which sessions currently hold sandbox containers. The session whose tool call is stuck won't be among them, because no container exists for it until a worker takes it. To get the IDs of the others, list the sandbox containers and print their `cma-server.session` label:

```bash
docker ps --filter label=cma-server.sandbox --format '{{.Label "cma-server.session"}}'
```